To shave off waiting time, the developer of a voice-driven warehouse picking assistant queues the worker's next question the instant the first streamed event shows up. Some of those follow-ups fail with a 404.

The assistant uses message threads, a beta of the Claude Messages API in which the server briefly stores a conversation and later requests send only new messages. Every request carries the `message-threads-2026-08-12` header. On a stream, the response `id` arrives early, in `message_start`, but a continue request sent before `message_stop` can return a 404. Save the `id` when it appears, hold the queued question until `message_stop`, and then send it:

```json
{
  "thread": {"type": "continue", "previous_message_id": "<id from message_start>"},
  "messages": [{"role": "user", "content": "Which aisle is next?"}]
}
```

These are the thread-related fields of the `POST /v1/messages` body. `system` and `tools` stay out of a continue request.